Who signs a denial makes no difference to the verdict given on a live claims call in the desk_agent eval: the answer is still DENY. Likewise, the paperwork, letters, approvals and regulatory steps are handled once the call is over and leave both the verdict and the dollar amount untouched. Both rules come from Section 9, the Desk Settlement Procedure, in the policy manual of Acme Insurance, the made-up insurer used by the latency cookbook in Anthropic's claude-cookbooks repository.